# Reconciling a Month of Claude Sonnet 5 Usage, Line by Line

An engineering manager has to explain $188 of Claude Sonnet 5 spending to finance. The usage log gives token counts in millions (MTok), and each kind of token has its own rate.

| Line | MTok | Rate | Cost |
| :-- | :-- | :-- | :-- |
| Input | 30 | $2 | $60 |
| Output | 6 | $10 | $60 |
| 5-minute cache writes | 4 | $2.50 | $10 |
| 1-hour cache writes | 2 | $4 | $8 |
| Cache reads | 100 | $0.20 | $20 |
| Batch input | 10 | $1 | $10 |
| Batch output | 4 | $5 | $20 |

*Why do writes cost more than input?* Storing a prompt in the cache is priced above the $2 base rate on Claude Sonnet 5, and the 1-hour cache costs double that rate.

*Why are the last two lines half price?* The Batch API takes 50% off input and output. These jobs produce long manuals that exceed the 128K output limit of the synchronous Messages API, so they use the Message Batches API with the `output-300k-2026-03-24` beta header, which permits up to 300k output tokens.

*Would another model change the rates?* Claude Sonnet 5.6 has the same $2 / $10 base price. Claude Opus 5.6 charges $4 / $20, Claude Fable 5.2 charges $8 / $40, and Claude Haiku 5.5 starts from $0.10 / $0.50. Cache read rates vary by model: 10% of base input on Sonnet 5; 5% on Opus 5.6, Opus 5.5, Sonnet 5.6, and Sonnet 5.5; 2.5% on Fable 5.2, Fable 5.1, Mythos 5.2, and Mythos 5.1. The same 100 MTok of reads would cost $10 on Claude Sonnet 5.6.